**Consequences of a clear on the Security posture page**

A clear removes an attestation from a control on claude.ai's Security posture page. Its comment is deleted, even one that you cannot see, and the deletion cannot be undone. An attestation still in effect ends, and the page does not always offer a way to attest on that control again. The Activity Feed records the clear without indicating that a comment was deleted.